**`prependPlugins` and `appendPlugins` in Claude Code**

`prependPlugins` and `appendPlugins` are managed settings that place an organization's mod before or after users' mods. A mod is a plugin that runs code inside Claude Code. Order matters because Claude Code fires an event at set points, such as before a tool runs, and passes it to each mod in turn. Both lists take ids made of the plugin's name, `@`, and the marketplace's name. By default, a directory mod that counts as the organization's runs before users' mods.

```json
{
  "prependPlugins": ["acme-guard@acme-tools", "sec-default@builtin"]
}
```

Here `sec-default@builtin` keeps the built-in guard, Claude Code's policy mod.